Requests sent too early from a newly created internal organization, the one for staff use of Claude under the Enterprise Frontier Safeguards (EFS) beta, are retained. This concerns only the new organization and none of the company's others. It applies when the Verification Portal states that ZDR will be copied over, and the waiting period ends once the new organization has Legacy zero data retention (Legacy ZDR) on.